**How to get a Claude Tag Bundle changed when the API can't do it**

The Claude Tag API (beta, for Claude Enterprise organizations only) can't edit every Bundle. For some Bundles, claude.ai is the only place to change the contents. Use these steps to hand the work to a person.

1. **State which part must change.** "Contents" means a Bundle's instructions, its repositories, its plugins, its credentials, and its domain entries. Name the part and the exact edit you want.

2. **Work out which Bundle is involved.** If the Bundle never appears in API lists and a direct request returns `404`, it might be one that Claude Tag manages for itself. A channel's own Bundle is an example: Claude Tag creates it for that channel, and people change it in claude.ai. If the Bundle is listed and readable but edits fail with `400` and `bundle_on_call`, it is the Bundle that claude.ai attached for an on-call setup.

3. **Choose the person by role.**
   - An organization owner or a Claude Tag admin can create, edit, and delete Bundles in claude.ai.
   - Deleting a Bundle that a channel rule applies requires an organization owner. A channel rule applies a Bundle to channels by name, and a Claude Tag admin can't delete such a Bundle.
   - A channel manager or an on-call member can make limited changes to some Bundles, so a small edit might be within their reach.

4. **Check the result where you can see it.** The on-call Bundle can be read again through the API after the edit. A Bundle that Claude Tag manages keeps returning `404`, so review it in claude.ai.